To get a shareable page out of a coding session, asking for something visual is enough, and so is asking for the page type by name. A link comes back, which can be opened in the desktop app or in a browser. Sharing happens from the page header, and later updates go automatically to the same URL. Anthropic gave these steps on June 18, 2026 for creating an artifact in Claude Code.